**Q: When should I not parallelize agents?**

Anthropic's March 2026 article on agent workflow patterns lists several conditions under which a parallel workflow, where agents run independent tasks simultaneously and their results are merged, is the wrong choice. Avoid it when agents need cumulative context or must build on each other's work. Skip it when resource constraints like API quotas make concurrent processing inefficient, or when there is no clear strategy for handling contradictory results from different agents. And if aggregating the results becomes too complex or degrades output quality, Anthropic says parallelization isn't worth it.